A graduate student has a file of genomic regions that differ in accessibility between his single-cell clusters. Motif searching is new to him, and he is unsure what to type at the command line. The scvi-tools skill in Anthropic's bio-research plugin includes a PeakVI reference for scATAC-seq (single-cell chromatin accessibility) analysis, and it gives a HOMER command for this step:

```
findMotifsGenome.pl significant_peaks.bed hg38 motif_output/ -size 200
```

The command names the peak file `significant_peaks.bed`, the genome `hg38`, the output directory `motif_output/` and the option `-size 200`. He produces the peak file beforehand in Python by exporting the significant differentially accessible peaks as a tab-separated BED file without a header. HOMER is one of three motif tools that the PeakVI reference lists, along with MEME and chromVAR, and it is the one for which the command is written out.